A developer building a language-tutoring chat app has written a helper that, before every call to the Claude API, removes the cache marker from the old last message and attaches it to the new one. The helper works, but it is one more thing to maintain.

Automatic prompt caching replaces it. Prompt caching reuses an already processed prefix of the prompt, and a breakpoint marks where that cached prefix ends. With automatic caching, `cache_control` is a top-level field on the request and sits on no content block:

```json
{
  "cache_control": {"type": "ephemeral"},
  "messages": [...]
}
```

The system puts the breakpoint on the last cacheable block. As the lesson gains turns, it moves the breakpoint forward, so the app never repositions anything itself. This applies on models and platforms that offer automatic caching.